Because an agent session keeps state and exchanges messages interactively, it cannot be submitted as a batch, and no batch mode exists for it. A developer estimating the cost of many Claude Managed Agents sessions should therefore use the model's standard token rates plus session runtime, with no reduction for batching. The modifier missing from that estimate is the Batch API discount, which belongs to the Messages API and doesn't apply to Managed Agents sessions.